**Q: A developer wants to skip permission prompts entirely. Which Claude for Government setting governs that, and does it cover Office too?**

The setting is **Bypass-permissions mode**, under **Integrations** on the admin portal's **Config** page, and its default is **Blocked**. It controls whether members can use the mode that skips permission prompts. That mode is called bypass-permissions mode in Claude Code and **Skip all permissions** in Claude for Microsoft 365. Coverage depends on conditions. It applies to Claude Code where your agency has the **Claude Code** section, to Claude Desktop 1.46388.1 or later, and to Claude for Microsoft 365 where your agency has the **Microsoft 365 features** card. Earlier Claude Desktop versions ignore it.